An agent update in Claude Managed Agents is sent as `POST /v1/agents/{id}` and only needs the fields that change. The agent is the persisted, versioned object that holds a model, system prompt, tools, MCP servers and skills, and every field missing from the update keeps its stored value. This body renames the agent and touches nothing else:

```json
{"name": "Invoice Helper"}
```

The preservation rule does not reach inside a `model` object. When an update supplies `model`, its omitted fields are replaced along with the object. `effort` is the lone exception, and it is kept only while the model `id` is unchanged.